A video-editing assistant should not offer its export function until the user has finished the timeline. The developer listed `export_video` in `tools` for the sake of a stable prompt cache, and it is available from the first turn.

That is the default in the Claude Messages API: each tool declared in `tools` is offered from the start. Declaring it with `defer_loading: true` keeps it withheld until a `tool_addition` block surfaces it:

```json
{
  "role": "system",
  "content": [
    {"type": "tool_addition", "tool": {"type": "tool_reference", "name": "export_video"}}
  ]
}
```

The same block brings back a tool that an earlier `tool_removal` block withdrew, which helps if export is paused during further edits. These blocks are part of mid-conversation tool changes, in beta on models that support mid-conversation system messages, such as claude-sonnet-5-6, with the `inline-tools-2026-09-15` or `mid-conversation-tool-changes-2026-07-01` beta header.